Some inputs simply lack a value that a JSON schema requires, and others fall into a case the schema has no way to represent. When Claude Opus 5.6 or Claude Sonnet 5.6 ends such a Claude API request with `"schema_enforcement_failed"`, another attempt seldom fixes it, and the request is better logged or handed to a human. Prevention lies in the design of the structured-output schema: cover each reply that could occur, and accept `null` for any value that the prompt treats as possibly absent.